A researcher studying group discussions copied some sample code into his Windows app, expecting one recording per speaker. After a session he finds participant names in the console and no per-speaker files.

The code is behaving as written. In the "Raw Audio Capture" example for the Zoom Video SDK, part of the Zoom plugin in Anthropic's knowledge-work-plugins repository, `AudioCapture::OnUserAudio` returns if either pointer is null and otherwise only prints the user's name from `user->getUserName()` using `std::wcout`:

```cpp
void AudioCapture::OnUserAudio(AudioRawData* data, IZoomVideoSDKUser* user) {
    if (!data || !user) return;
    
    // Process per-user audio
    // Could write to separate files per user
    std::wcout << L"Audio from: " << user->getUserName() << std::endl;
}
```

The method does not save any audio. A comment notes that it could write separate files per user, so the researcher has to add that writing code himself.